Platform engineer Oyelaran spent an evening patching a small annoyance in Inspector, one of the Model Context Protocol (MCP) tools, and now wants to send the code upstream. A colleague has done the same for one of the MCP reference servers. Both should know the rule before going further: among the MCP SDKs and tools, Inspector and the reference servers accept issues only. A pull request is therefore not the way to contribute to either. Oyelaran instead opens an issue describing the problem, and since a problem with an SDK or tool is reported in that project's own repository, he files it in Inspector's repository within the `modelcontextprotocol` GitHub organization. His colleague opens an issue in the repository that holds the reference servers. For other MCP SDKs and tools, each repository sets its own rules for contributions.